`mode`, a field of the `voice` object in Claude Code settings, picks how the voice dictation key works. With `"hold"`, you keep the key down while speaking and release it to stop. With `"tap"`, one tap starts recording and a second tap sends. If `enabled` is `true` and `mode` is left out, Claude Code uses `"hold"`. Dictation needs a claude.ai account. This example enables tap dictation:

```json
{
  "voice": {
    "enabled": true,
    "mode": "tap"
  }
}
```